**Partial payloads and session records in the commerce-agents shopping agent**

While a response is streaming, the shopping agent in anthropics/commerce-agents has partial payloads to handle, and its built-in components also have to be joined to session records. Anthropic's repository places both jobs in a single module of the `shopping_agent` Python package, which holds what the agent's three runtime paths share. The module is `enrichment.py`, found under `shopping-agent/core`.